A recurring job in Claude Managed Agents may need a cap on each run now, no cap for a while, and a cap again later. A scheduled deployment supports this, since the budget that it carries is both clearable and re-addable, unlike a session budget, whose removal is one-way. Each session that the deployment fires receives a copy of that budget. The setting on the scheduled deployment is its deployment budget.